**Stops whose duration disagrees with their timestamps**

The short Operations page, from the morning-plant-pulse skill in the Claude for Manufacturing plugin, holds out the minutes of any stop whose duration disagrees with its timestamps. The full Operations page does the same under step 4 of the daily-production-report skill. As a result, the short page's Month view always equals the full page. The conflict is listed on the stop's row and under each table.